Learners who want their knowledge of Claude on Vertex AI checked as they study meet a quiz at the end of every topic module, which makes eight module quizzes. A final assessment quiz brings the total to 9, and a completion badge is the last item listed. This structure belongs to "Claude with Google Cloud's Vertex AI", a course on Claude Academy.